A general counsel at a robotics firm receives a disclosure for a gripper latch and wants to know whether a patent would serve the purpose her company files for. The strategic-value screen of the invention-intake skill, in Anthropic's claude-for-legal ip-legal plugin, poses different questions for each of three patent strategies.

Under an offensive strategy (build to assert), Claude asks whether the asset is assert-worthy and whether the competitive landscape is one where the company would want to sue. A narrow, easily designed-around patent has lower offensive value than a broad mechanism claim. Under a defensive strategy (build to protect FTO, freedom to operate), the question is whether competitors are filing in the area, since a defensive filing where nobody files is wasted spend. Under a licensing or revenue strategy, Claude asks whether the invention is licensable, who would pay for it, and under what circumstances.